A chess club's pairing tool, built in Rust, is about to gain a step where Claude reads emailed game results into a struct. Its maintainer has been editing the dependency list by hand and guessing at which optional features to switch on.

One command sets up typed structured outputs, where Claude's JSON follows the schema of a Rust type, for the Claude Rust SDK:

```bash
cargo add anthropic schemars serde --features anthropic/schemars,serde/derive
```

It adds three crates, `anthropic`, `schemars` and `serde`, and turns on two features: `schemars` on `anthropic` and `derive` on `serde`. The result type then derives `Deserialize` and `JsonSchema`:

```rust
#[derive(Debug, Deserialize, JsonSchema)]
struct GameResult {
    white: String,
    black: String,
    draw: bool,
}
```

Calling `client.messages().parse::<GameResult>(params).await?` sends the transformed schema as `output_config.format`, and the deserialized value comes back in `parsed_output`.